At runtime, an enum value from the Anthropic Ruby SDK is always a primitive, for example the symbol `:auto`. It is never a `T::Enum` instance, since the library does not depend on `sorbet-runtime` and can't provide those without it. Type information for Sorbet still ships with the gem as comprehensive RBI definitions. The SDK's name for these primitive enum values is "tagged symbols."

```ruby
# Revealed type: `T.all(Anthropic::MessageCreateParams::ServiceTier, Symbol)`
T.reveal_type(Anthropic::MessageCreateParams::ServiceTier::AUTO)
```